**Is a subagent roster enough for hundreds of documents?**

*My Claude Managed Agents agent already delegates to copies of itself. Sometimes a job brings hundreds of documents. Should I just let the roster handle it?*

Give it dynamic workflows too. In Claude Managed Agents (beta), an agent whose work splits into independent pieces should have workflows enabled, plus a `system` prompt line saying when to start a workflow run. A run copes with many-piece work, such as hundreds of documents, better than a roster (the list of subagents the coordinator can call). These Python SDK arguments to `client.beta.agents.create` set both:

```python
system="Delegate independent sub-questions to copies of yourself. When a request needs dozens of sources read, start a workflow run that reads them in parallel and combines the findings.",
multiagent={"type": "multiagent_20261001",
            "subagents": {"type": "enabled", "predefined_agents": [{"type": "self"}]},
            "workflows": {"type": "enabled"}},
```